**Q: My notes from late July 2026 say Dreams doesn't list Claude Opus 5 among its models. Is that still right?**

Your notes are out of date by a few days. Claude Opus 5 (`claude-opus-5`) launched on July 24, 2026, and Dreams added it as a supported model about a week later, on August 1, 2026. Update the entry to show Claude Opus 5 as supported from that date. It is worth recording the feature's status next to it: Dreams was a research preview on the Claude Platform when support for Claude Opus 5 was announced.